# Worked Example: Which Agent Runs This Thread?

A developer using Managed Agents on the Claude API wants to know which agent is behind a particular thread and how its tools are set up. She calls the beta Get Session Thread endpoint and gets back a `BetaManagedAgentsSessionThread`, the object that stands for one execution thread within a session. Her response matches the example, shortened here:

```json
{
  "id": "sthr_011CZkZVWa6oJjw1rgXZpnBt",
  "agent": {
    "id": "agent_011CZkYqphY8vELVzwCUpqiQ",
    "execution_identity": { "type": "service_account" },
    "model": {
      "id": "claude-opus-5-5",
      "effort": { "type": "low" },
      "inference_geo": "inference_geo",
      "speed": "standard"
    },
    "name": "Researcher",
    "tools": [
      {
        "configs": [],
        "default_config": {
          "enabled": true,
          "permission_policy": { "type": "always_ask" }
        },
        "type": "agent_toolset_20260401"
      }
    ],
    "type": "agent",
    "version": 1
  },
  "session_id": "sesn_011CZkZAtmR3yMPDzynEDxu7",
  "status": "idle",
  "type": "session_thread"
}
```

She first confirms what she is holding. The `type` is `session_thread`, the thread ID has the `sthr_` prefix, the session ID has the `sesn_` prefix, and `status` reads `idle`. In the full example, `archived_at`, `parent_thread_id` and `workflow_run_id` are all `null`.

The `agent` object answers her first question. Its ID starts with `agent_`, its name is `Researcher`, and it is at version 1. The nested `model` names `claude-opus-5-5` along with `effort`, `inference_geo` and `speed`. The unshortened object also carries `description`, `system`, `mcp_servers` and `skills`.

For her second question she reads `tools`. Its one entry has the type `agent_toolset_20260401`, an empty `configs` array, and a `default_config` that is enabled with the permission policy `always_ask`. The agent's `execution_identity` is of type `service_account`.